**End-to-end flow for per-session input files**

*Self-hosted Managed Agents, one sandbox per session, launched by a spawn script. What's the sequence for getting input files in?*

There are three steps in Claude Managed Agents (beta), and you implement all of them, because Anthropic doesn't mount files into self-hosted sandboxes:

1. **Reference the files.** Put pointers such as an S3 path or commit SHA in the session's `metadata` field.
2. **Read the references.** In the spawn script or the `--on-work` handler (the script that `ant beta:worker poll --on-work` calls for claimed work), fetch the session with `GET /v1/sessions/{session_id}` and read `metadata`.
3. **Stage the files.** Get them into the working directory before any tool runs.

Step 2 needs its own request because the claimed work item holds the session ID without the metadata.